# How to Detect a Corporate Proxy Before Zoom Windows SDK Authentication

The Zoom plugin, a partner-built Claude plugin in Anthropic's knowledge-work-plugins repository, includes a guide to authenticating with the Zoom Meeting SDK for Windows. One step in that guide is optional. An app needs it only when it runs behind a corporate proxy or needs SSL certificate handling, and most apps can skip it. When it is used, the network connection handler is registered after `InitSDK` but before authentication.

**Step 1: Define the handler.** Include `network_connection_handler_interface.h`, subclass `INetworkConnectionHandler`, and override its three callbacks.

```cpp
#include <network_connection_handler_interface.h>

class MyNetworkHandler : public INetworkConnectionHandler {
public:
    void onProxyDetectComplete() override {
        g_proxyDetected = true;
    }
    void onProxySettingNotification(IProxySettingHandler* handler) override {
        // Handle proxy settings if needed
    }
    void onSSLCertVerifyNotification(ISSLCertVerificationHandler* handler) override {
        // Handle SSL cert verification if needed
    }
};
```

**Step 2: Register it and wait.** `CreateNetworkConnectionHelper` fills in an `INetworkConnectionHelper*`, and that helper accepts the handler. The code then loops until the `g_proxyDetected` flag is set, processing Windows messages and sleeping 100 milliseconds on each pass.

```cpp
bool WaitForProxyDetection() {
    INetworkConnectionHelper* networkHelper = nullptr;
    CreateNetworkConnectionHelper(&networkHelper);

    if (networkHelper) {
        networkHelper->RegisterNetworkConnectionHandler(new MyNetworkHandler());

        while (!g_proxyDetected) {
            MSG msg;
            while (PeekMessage(&msg, NULL, 0, 0, PM_REMOVE)) {
                TranslateMessage(&msg);
                DispatchMessage(&msg);
            }
            std::this_thread::sleep_for(std::chrono::milliseconds(100));
        }
        return true;
    }
    return false;
}
```

If no helper was created, the function returns `false` without registering anything.

**Step 3: Authenticate.** Once `onProxyDetectComplete()` has fired, the guide treats it as safe to proceed with authentication, which means creating the auth service, setting its event listener and calling `SDKAuth` with a JWT (JSON Web Token).